Eleven tools in one Claude marketplace listing have names that refer to portals or portal products. Seven of them concern portal products:

- `list_portal_products`
- `get_portal_product`
- `create_portal_product`
- `update_portal_product`
- `delete_portal_product`
- `publish_portal_product`
- `list_portal_product_sections`

The remaining four concern the portals themselves:

- `list_portals`
- `get_portal`
- `create_portal`
- `update_portal`

All eleven belong to Swagger, which is listed under the tagline "Build, govern, and document APIs."